When transactional emails go missing or bounce, or when SPF, DKIM, and DMARC need diagnosing, the Claude marketplace on claude.com lists a plugin that claims to diagnose each of these. The same listing says that it can plan a safe provider migration. The plugin making these claims is Transactional Email & Deliverability - Automations.app.